Guidelines produced in the current session with `/brand-voice:generate-guidelines` are already in the conversation, and they are regarded as the freshest version and the one reflecting what the user most recently intended. For that reason they head the lookup order for brand guidelines in Tribe AI's Brand Voice plugin for Claude Cowork. Without them, Claude is told to check `.claude/brand-voice-guidelines.md`, and failing that, to ask the user. The search ends at the first hit. This three-stage order is set by the plugin's brand-voice-enforcement skill.